**Q:** If a working capital asset goes up, it shows as a positive on the cash flow statement, since assets increased. Right?

**A:** It is negative. Anthropic's 3-statement-model skill, in the anthropics/financial-services repository, treats an increase in a working capital asset as a use of cash. Its other Cash Flow Statement checks are that Net Income at the top of CFO (cash flow from operations) matches the Income Statement, and that non-cash add-backs such as D&A (depreciation and amortization) and SBC (stock-based compensation) tie to their source schedules or statements. CapEx should tie to the PP&E schedule or fixed asset roll-forward, and financing activities should tie to debt and equity changes on the Balance Sheet. Ending cash must match Balance Sheet cash, and beginning cash must equal prior-period ending cash.